# Generated and hand-written code in anthropic-sdk-python

A generator produces most of the code in the Anthropic SDK for Python, which is hosted on GitHub as anthropics/anthropic-sdk-python. This affects where a contributor's work goes and what happens to it later.

Hand edits to the code are persisted from one generation to the next. They carry a risk, however: a manual patch and a change coming from the generator may collide in a merge conflict. Two directories are outside the generator's reach, according to the repository's CONTRIBUTING.md. It will never modify what is inside `src/anthropic/lib/` or `examples/`.

For `examples/`, this means that contributors can freely edit the existing files or add new ones. A new example is saved as `examples/<your-example>.py` and uses this shebang, the line that names the program that runs the file:

```py
#!/usr/bin/env -S uv run python
```

The file is then marked executable and run against the API:

```sh
$ chmod +x examples/<your-example>.py
$ ./examples/<your-example>.py
```

Documentation follows a different route from code. The SDK's documentation lives at platform.claude.com/docs/en/api/sdks/python, and someone who wants a change made there suggests it by opening an issue.

One condition covers contributions to the repository in general. By contributing, a person agrees that the contributions are licensed under the Apache License, Version 2.0, whose text is in the repository's `LICENSE` file.